Rosa, a team lead whose developers build with managed agents, wants a notification whenever someone turns that capability on or off for the organization. At present she hears about it only when a developer complains.

A small job against the Compliance API covers this. It calls `GET /v1/compliance/activities` and scans the `updates` array of every `ClaudeOrganizationSettingsUpdated` activity, the record of organization setting changes. A change to the managed agents setting is a `ManagedAgentsEnabled` update, identified by `type` `"managed_agents_enabled"`. Its `current_value` and `previous_value` are optional booleans or null, for example:

```json
{
  "type": "managed_agents_enabled",
  "previous_value": true,
  "current_value": false
}
```

The job notifies Rosa when it meets that `type`, and it handles null or missing values without failing.